**Our serializer sorts keys alphabetically to make diffs cleaner. Any harm in that for Claude API calls?**

It can break a resumed turn. With Resumable Messages, the beta feature that continues a stopped response using a token, the JSON keys inside `tools` and `output_config` have to appear in the same order on the resuming request as before. If the first request went out unsorted and the resuming one passes through your sorting serializer, the API can return `resumption_request_changed` even though no value differs. Some JSON libraries and databases reorder keys on their own, so check every layer that the request body passes through between the two calls.